**`invalid_request_error` from user profile ID validation**

`invalid_request_error` is the error type, returned with status `400`, for a request whose user profile ID fails validation. A user profile ID is the `uprof_` value for one end customer, and a malformed one is among the causes of failure. These platforms validate it on every request:

* the Claude API
* Claude Platform on AWS
* Claude Models on Google Cloud (Anthropic managed)
* Microsoft Foundry deployments hosted on Anthropic

Amazon Bedrock and Claude Models on Google Cloud (Google managed) aren't on this list.